Reviewing a prior authorization request means confirming who the provider is, checking the diagnosis codes and locating the coverage policy that applies. Anthropic's prior-auth skill for Claude Code, in the anthropics/healthcare GitHub repository, assigns each of these jobs to its own required MCP connector in the Intake & Assessment subskill. Provider verification goes to the NPI MCP Connector, diagnosis code validation to the ICD-10 MCP Connector, and policy search and retrieval to the CMS Coverage MCP Connector.